Two imports and one chained expression are enough to describe a basic Messages request to the Claude API in the Anthropic Java SDK. The expression below caps the tokens at 1024, supplies a single user turn and selects the model constant `Model.CLAUDE_OPUS_5_6`:

```java
import com.anthropic.models.messages.MessageCreateParams;
import com.anthropic.models.messages.Model;

MessageCreateParams params = MessageCreateParams.builder()
    .maxTokens(1024L)
    .addUserMessage("Summarize the builder pattern in one line.")
    .model(Model.CLAUDE_OPUS_5_6)
    .build();
```

Both imported classes live in the package `com.anthropic.models.messages`. The object that results is a `MessageCreateParams`, ready to be passed to `client.messages().create(...)`.